**Comparison: Two Analysis Skills and Their Limits in Facebook Ads Optimizer - Automations.app**

The Claude marketplace listing for Facebook Ads Optimizer - Automations.app introduces the plugin this way: "Audit Facebook and Instagram ads, check Meta Pixel and Conversions API, draft creative, and plan read-only Meta Ads improvements. Includes 10 instruction-only skills." Two of those ten skills, one for audiences and one for budgets, state their own limits on making changes.

| | `facebook-ads-audience-placements` | `facebook-ads-budget-bidding` |
|---|---|---|
| Kind of work | Analysis | Review |
| Subjects covered | Meta ad-set audiences, Advantage+ controls, placement breakdowns | Meta Ads spend pacing, cost targets, delivery constraints, proposed reallocations |
| Stated limit | Does not propose sensitive targeting and does not change campaigns | Makes no account or budget changes |

The skills look at different parts of an advertising account. Audiences and placements belong to `facebook-ads-audience-placements`, which also covers Meta's Advantage+ controls. Money and delivery belong to `facebook-ads-budget-bidding`, which considers how spend is pacing, what the cost targets are and what constrains delivery.

Their limits overlap without being identical. Both leave changes unmade: the audience skill does not alter campaigns, and the budget skill alters neither the account nor its budgets. Proposed reallocations are something the budget skill reviews rather than carries out. The audience skill has a further restriction on the content of its advice, since it does not propose sensitive targeting. Both fit the plugin's description of the Meta Ads improvements it plans as read-only.